Claude Tag, Claude working in a Slack workspace, can tell you directly whether it can reach a link from a given channel. Asking is the fastest way to find out. After pasting the link, send:

```text
@Claude can you read the doc I just linked?
```

The reply is either a yes or "that site isn't allowed here." The answer holds for the channel where you asked, since admins allow sites per channel.